Replacement of a revoked certificate authority (CA) comes after the new connect tokens are deployed, when a Claude Enterprise MCP tunnel has both a leaked connect token and a revoked CA. Calls fail until the CA is replaced, but the order stays the same. The Owner creates new connect tokens, the engineer who runs the tunnel stack deploys them to each affected cluster or host, and then the engineer replaces the revoked CA.